Interior Design AI, a plugin in the Claude marketplace that makes top-down furniture plans from room briefs, comes with two components. One is a connector called Interior Design AI Megascenes, which connects to megascenes.com. The other is a skill named `room-plan-composition-megascenes`, intended for cases where a person wants a finished top-down room plan.